**Q: Our team always means to write tests and then abandons them once the code gets messy. Did anyone at Anthropic break that habit with Claude Code?**

Anthropic's Security Engineering team did, according to the company's July 24, 2025 article "How Anthropic teams use Claude Code". The team's old workflow was described as "design doc → janky code → refactor → give up on tests". The replacement had three parts: the engineers asked Claude for pseudocode, guided it through test-driven development (writing tests first and building code to pass them), and checked in periodically on its progress. Anthropic said the new approach resulted in more reliable, testable code.